The `auto` permission policy in Claude Managed Agents can leave a tool call without a determination, and in that case the call pauses for the developer's decision. The `always_ask` policy is the other setting that pauses a call. Either way the session waits until the client sends a tool confirmation event that allows or denies the call. In the Anthropic Java SDK, whose Managed Agents API is under `client.beta()`, that event is built with `BetaManagedAgentsUserToolConfirmationEventParams`.